A studio making a dialogue tool for video game writers wants a trial partner to run a heavy month of script generation before launch, paid for by the partner's own organization. The partner intends to allow a few hundred dollars a month when connecting.

That amount is above what's permitted at this stage. The tool is a Linked billing app, part of the Claude Platform OAuth beta, where Anthropic charges a linked organization for the requests the app bills to it. Each person who links while the app isn't live must set a monthly spend cap of $50 USD or less.

The studio should tell the partner to enter a cap no higher than $50 USD and size the trial to fit within it. The rule is per person linking, so every other test user who links before the app goes live must also choose $50 USD or less.